An engineering manager, Daniel, is deciding whether one Claude Code add-on can serve several people on his team. One person migrates data, another watches performance, a third handles upgrades and a fourth looks after access settings, all on CockroachDB. He asks how wide the coverage is.

The marketplace listing for the CockroachDB plugin for Claude Code says it ships with 22+ structured skills across 9 operational domains, a domain being an area of database work under which skills are grouped. The listing names four of these domains: onboarding and migrations, observability and diagnostics, operations and lifecycle, and security and governance. Those four line up with the roles on Daniel's team. He should note that the count is given as "22+" rather than an exact number, and that only four of the 9 domains are named.